**The `codebase-onboarding` example frontmatter**

`codebase-onboarding` is an example Agent Skill for Claude Code whose SKILL.md frontmatter uses both required fields and two optional ones. Each field sits on its own YAML line between `---` markers:

```yaml
---
name: codebase-onboarding
description: Helps new developers understand the system works.
allowed-tools: Read, Grep, Glob, Bash
model: sonnet
---
```

Here `name` and `description` are the required fields. The optional `allowed-tools` pre-approves four tools while the skill is active, and the optional `model` selects `sonnet`.